An auction house's bidding assistant holds long chats about a large catalog. When a lot is withdrawn, the assistant needs a new standing rule at once, and the developer wants the prompt cache for the earlier conversation to remain valid.

On supported models, the Messages API accepts a mid-conversation system message for this. It is an entry with `"role": "system"` that directly follows a user turn:

```python
messages.append({"role": "user", "content": "What about lot 14?"})
messages.append({"role": "system", "content": "Lot 14 is withdrawn. Do not suggest bids on it."})
```

Its authority equals that of the top-level `system` field, and adding it leaves the prompt cache for everything before it valid. The entry isn't a one-time note. Since the application resends the history by default, it keeps the system message at the same position in later requests.